**Reference notes: four integration identifiers in Claude Code 2.1.271**

These entries cover names that matter where Claude Code connects to gateways, servers, clients and the Claude API. Each describes a change made in version 2.1.271.

**`multiplier`**
- Where: the `modelPricing` managed setting, and the Claude apps gateway `pricing` block.
- Change: values above 1 became supported, up to a maximum of 10.
- Purpose: an organization can use it for marked-up internal chargeback rates.

**`--drain-marker-file <path>`**
- Where: the `claude self-hosted-runner` command.
- Condition: the named file exists at a SIGTERM drain.
- Effect: the runner's exit is reported to the server as a host drain.
- Limit: the report serves telemetry only.

**`claude mcp serve`**
- Change: a tool call that is still running sends a progress update every 30 seconds.
- Effect on display: clients show that the call is still running.
- Effect on timeouts: a long command that prints nothing is not aborted by idle timeouts.

**`claude-api`**
- What it is: a skill bundled with Claude Code.
- First update: the skill enables `eager_input_streaming` on streaming custom tools.
- Second update: the skill starts deliverable-shaped Managed Agents work with `user.define_outcome`.

Two of these entries are additions, since the `--drain-marker-file` flag and support for a `multiplier` above 1 were new in 2.1.271. The other two modify things that already existed: `claude mcp serve` was improved, and the `claude-api` skill was updated.